When a question appears twice in a data channel, Claude can be instructed to suggest scheduling it; when someone spots an error, it can be told to draft a fix that a data team member then reviews. Other rules in the same instruction are to show the plan or SQL before running anything important, to consult incidents, releases and Slack discussions before explaining why a number changed, to mark verified apart from assumed, and to close with open data quality warnings. These rules make up part of the self-serve data starter instruction in Anthropic's Claude Tag guide for startups.